When a feature ships or an existing one changes, the analytics tracking plan has to be brought up to date. The Product Tracking Skills plugin handles this ongoing work with a dedicated command, used after the first round of instrumentation is done:

```
/product-tracking-instrument-new-feature
```

It is one of the plugin's seven slash-command skills for product analytics.